The classifier in Claude Code's auto mode, a separate model that reviews most actions before they execute, checks intent and does not check correctness. Whether the code works is outside what it catches. Suppose a user asks Claude to refactor authentication and Claude produces authentication that is broken. The classifier lets that change through, because broken is not the same as dangerous.